An access message that comes back after tagging Claude in a channel is a reason to contact the admin. The background is that an organization can restrict Claude Tag to particular roles, and some do. Having Claude Tag installed in the workspace is one requirement for using it, and a person's own access to it in a channel is a separate one.